**Handler context and error names in MCP TypeScript SDK v2**

`ctx.mcpReq.signal` and `ctx.http?.authInfo` are what a handler reads in v2 of the Model Context Protocol (MCP) TypeScript SDK, in place of v1's `extra.signal` and `extra.authInfo`. The error names changed as well: `McpError` is now `ProtocolError`, and `ErrorCode` is now `ProtocolErrorCode`. Anthropic's mcp-builder skill records all four changes in the v1-to-v2 table of its Node/TypeScript guide for SDK v2.